In the legal-hold skill of Anthropic's litigation-legal plugin (claude-for-legal repository), the default hold notice template contains a "DO NOT" block addressed to custodians, the individuals likely to hold responsive material. It forbids destroying such material and forbids automatic clearing of messages. A later line settles doubtful cases in favor of keeping the item.

```
DO NOT:
- Delete, modify, destroy, or dispose of any potentially responsive material
- Auto-delete or "Inbox Zero" any email or messaging
```

```
IF YOU ARE UNSURE whether something is covered, ERR ON THE SIDE OF PRESERVING.
```